A real estate platform has market guides maintained by an editorial team and personal notes that grow with each broker's work. Mixing both in one pile makes ownership unclear. Claude Managed Agents lets a session attach up to 8 memory stores (public beta), each a collection of text documents that persists across sessions. Several stores fit when slices of memory have different owners or lifecycles. Here that means a read-only shared reference plus a read-write store per user, shown in the Python SDK:

```python
session = client.beta.sessions.create(
    agent=agent.id,
    environment_id=environment.id,
    resources=[
        {"type": "memory_store", "memory_store_id": guides.id, "access": "read_only"},
        {"type": "memory_store", "memory_store_id": broker.id, "access": "read_write"},
    ],
)
```

Another pattern is one store per end-user, team or project, all sharing a single agent config.